**Q: Does the order of plugins in marketplace.json matter to validate-plugins? Can two entries share a name?**

Order matters, and names cannot repeat. The `validate-plugins` action in anthropics/claude-plugins-community checks Claude plugin marketplace files against numbered rules called invariants. Invariant I1 requires the `plugins[]` array to be alpha-sorted by `name`. Invariant I2 forbids duplicate `name` values. The two differ in default severity: the `warn-invariants` input, which lists codes treated as WARN instead of ERROR, defaults to `"I1 I3 I5 I8"`. With that default, an unsorted list (I1) produces a warning, while a duplicate name (I2) is an error.